Each time the invoicing key of a solar installer changes, someone retypes it by hand so that Claude can keep answering invoice questions in Slack. The developer wants a Python job to do it.

The key is a `bearer` credential, the type for a key or token sent in an HTTP header, in a Claude Tag Bundle, which holds credentials for outside services. The Claude Tag API (beta, Claude Enterprise organizations only) rotates it with an update, using an Enterprise Admin API key with `write:claude_tag`:

```python
import os

client = anthropic.Anthropic()

secret = os.environ["NEW_BILLING_API_KEY"]

credential = client.beta.organization.claude_tag.bundles.credentials.update(
    "apc_01SvpyRQK3nN6eH9uhRA7n1q",
    bundle_id="capp_011CZkZjLP1cWxj5EtMmdgbq",
    auth={
        "type": "bearer",
        "headers": [{"name": "Authorization", "value": f"Bearer {secret}"}],
    },
)
```

The `auth` object must include every header that the credential needs, each with its whole value. Before rotating, the job should read the credential and check its hosts and settings, which apply to the new secret.